**Noticing an ending claude.ai login from `claude -p` output**

Fewer than 10 days before the later of a stored claude.ai login's two end dates, Claude Code starts flagging it in `claude -p` runs that use text output. The notice goes to stderr, so check that stream. Although the later date triggers it, the earlier date is the deadline for signing in again through `claude auth login` or `/login`. The text to look for is `Warning: this sign-in`.